**anthropics/cwc-workshops**

`anthropics/cwc-workshops` is a GitHub repository that holds materials from Code with Claude workshops, which Anthropic runs. Its README describes the contents as workshop materials and states that the repository is not maintained and not accepting contributions. The license is the Apache License 2.0. Each workshop sits in its own directory, such as `rightmodel/` or `building-blocks/`.